Listing and development happen in two different repositories for Anthropic's Claude Code plugins, the extensions that add slash commands, agents, hooks and MCP servers. The plugins are developed in the claude-plugins-official repository, and installation pulls them from there. They nonetheless remain listed in the `anthropics/claude-code` repository, through the marketplace named `claude-code-plugins`.